**Can Claude still use MCP tools if the organization blocks `mcp_servers`?**

Yes, provided the application holds the Model Context Protocol (MCP) connection itself. Turning off **Allow access to the MCP connector** makes Messages API requests with `mcp_servers` fail, but a client run by the developer is untouched by that setting. The application connects to the server with an MCP SDK, lists the tools, and converts them into Claude API tools for the SDK's tool runner. Anthropic's SDKs for Python, TypeScript, C#, Go, Java, PHP and Ruby supply that conversion under the name client-side MCP helpers; Rust does not have them.